**Building a tool-using agent in Ruby on Claude Opus 5.6, and I'd like to try task budgets. What's the beta called, and do I drop `max_tokens` once the budget is there?**

The beta name is `task-budgets-2026-03-13`, and `max_tokens` stays in the request. The budget is a hash with `type: :tokens` and a `total`, nested under `task_budget` inside `output_config`. It is sent alongside `max_tokens`, `tools` and `messages`:

```ruby
response = client.beta.messages.create(
  model: :"claude-opus-5-6",
  max_tokens: 16000,
  output_config: { task_budget: { type: :tokens, total: 64_000 } },
  tools: tools,
  messages: messages,
  betas: ["task-budgets-2026-03-13"]
)
```

This example pairs a 64,000-token budget with `max_tokens` of 16000. The call uses `client.beta.messages.create` because the Anthropic Ruby SDK accepts `betas:` only on `client.beta` methods.